**Q: New here. Anthropic keeps saying "commercial" and "consumer" products. Which Claude products are which?**

Anthropic distinguishes two groups. Commercial products include Claude for Work and the Claude API. Consumer products include Claude Free and Claude Pro. These names are examples of each group, not necessarily complete lists.

Knowing your group tells you which guidance to read. For instance, Anthropic's explanation of its Data Processing Addendum (DPA), which is automatically incorporated into the Commercial Terms of Service and accepted along with them, is written for commercial products. Consumer products are addressed separately. If you reach Claude via a third-party platform or service provider, your use in those cases is governed by that platform's terms of service.